**Q: Our scripts manage MCP tunnels through the Admin API at `/v1/organizations/tunnels`. Isn't that still the current way to do it on the Claude API?**

Those endpoints have been superseded. The newer interface is the Tunnels API, with endpoints such as `GET /v1/tunnels/{tunnel_id}` for fetching a tunnel by ID. Your scripts aren't cut off yet, because the Admin API endpoints at `/v1/organizations/tunnels` remain available during a migration window.

Two conditions come with the move. Requests to the Tunnels API must include the header `anthropic-beta: mcp-tunnels-2026-06-22`. The Tunnels API is also in research preview, so it may change without a deprecation period even though it is the replacement.